**Token counting supposedly ignores `compaction`. So why did my count request with that parameter come back as a 400?**

Look for an async tool result in your history. The Claude API's token counting endpoint does ignore `compaction`, the parameter used for on-demand compaction (beta, header `compact-2026-09-04`), but there is one exception.

With async tools, a `tool_result` block can carry `status: "running"`. When a token counting request sets `compaction` and its `messages` include a block like that, it gets the same 400 error that a real compaction request would get. This holds while the block remains in `messages`, even if the tool has since finished.

Since the endpoint otherwise does nothing with the parameter, leave `compaction` off when you only want a count.